**Why MCP measures cache freshness in milliseconds**

Some use cases in Tasks, part of the Model Context Protocol (MCP), need a time to live (TTL) shorter than one second. The protocol's designers also wanted all TTLs in MCP to share one consistent unit. Those two considerations led SEP-2549 "TTL for List Results" to pick integer milliseconds rather than seconds for the freshness field on results like `tools/list` and `resources/read`, a field named `ttlMs`. The proposal was created 2026-04-09 and reached Final status; it does not reflect protocol changes made afterward, which the current specification records.